**Deleting a Claude API file with a gcloud access token**

The output of `gcloud auth application-default print-access-token` serves as the bearer token when a file is deleted on Google Cloud (Anthropic managed). The URL path names the project, the `global` location, the workspace and finally the file, so this curl example sends no workspace header:

```bash
curl https://claude.googleapis.com/v1/projects/$ANTHROPIC_GOOGLE_CLOUD_PROJECT/locations/global/workspaces/$ANTHROPIC_GOOGLE_CLOUD_WORKSPACE_ID/invoke/v1/files/$FILE_ID -X DELETE -H 'anthropic-version: 2026-10-21' -H "Authorization: Bearer $(gcloud auth application-default print-access-token)"
```

This is the Google Cloud form of Delete File, an endpoint in the Claude API's beta reference.